A podcast editing tool's developer saves a show-notes prompt as `notes/shownotes.md`, runs `ant apply .`, and finds nothing about it in the plan. `ant apply` (`ant` CLI 1.30.0 or later) turns files into Claude API resources, and it infers a file's kind from a top-level `type` field, a parent directory such as `agents/`, or a name starting with the kind. Files matching none of these are passed over during a directory walk, which keeps READMEs and CI configuration out of the plan.

Naming the file on the command line stops the skipping:

```bash
ant apply notes/shownotes.md
```

A named Markdown file with no inferable kind is treated as an agent. YAML and JSON get no such default: naming one whose kind can't be inferred is an error.